**Edge case: a new user message arrives, and server-side compaction immediately summarizes the old conversation. Is the new turn charged for those old tokens?**

No. In the Claude API's task budgets beta (header `task-budgets-2026-03-13`), the budget covers one turn, which starts at a user message with no tool results. Tokens from before that turn do not count, even when a compaction at the start of the turn summarizes them. The exclusion is narrower than it sounds, however. Today it applies only to the budget carried across a server-side compaction. History from earlier turns that is still sitting in the context continues to count against the countdown. Tokens that the current turn itself used before a mid-turn compaction also remain charged.